**Q: My hooks are configured in `.claude/settings.local.json` and never fire. I'm already passing `setting_sources=["project"]` in the Claude Agent SDK for Python. What's missing?**

The list needs `"local"`. The `setting_sources` option decides which filesystem settings load, and `.claude/settings.local.json` belongs to the `"local"` source, while `"project"` maps to `.claude/settings.json`. Hooks, the scripts that run automatically on events such as tool calls, load from the local file only when `"local"` is in the list. Pass both values:

```python
from claude_agent_sdk import ClaudeAgentOptions

options = ClaudeAgentOptions(
    model="claude-opus-5-5",
    cwd="chief_of_staff_agent",
    allowed_tools=["Bash", "Write", "Edit", "MultiEdit"],
    setting_sources=["project", "local"],
)
```

The `"project"` entry loads the shared settings, CLAUDE.md and slash commands, and the `"local"` entry loads the gitignored file where these hooks are configured.